To tidy her exported transcripts, Adaeze drops every entry whose content list is empty. A teammate reading the export later complains that a conversation jumps without explanation.

The Compliance API's "Retrieve remote session messages" endpoint (`GET /v1/compliance/apps/sessions/remote/{claude_remote_session_id}/messages`) separates "no content" from "content withheld" with the boolean `content_unavailable`. It is true when the stored content could not be decrypted or exceeded the server's per-event size bound, and `content` is empty in that case.

The flag is also true on an entry that is not a message and stands in for stored records the endpoint does not return. For some products a session is returned as the messages of the user's chat; there it also marks a message whose text is withheld and an entry standing for withheld tool calls. Adaeze should keep flagged entries and show a placeholder for them.